**Must I paste source files into the prompt for a Claude Managed Agents session to see my codebase? It lives on GitHub.**

No pasting is needed. Add a `github_repository` entry to the `resources` array when you create the session (TypeScript):

```typescript
const session = await client.beta.sessions.create({
  agent: { type: "agent", id: agent.id, version: agent.version },
  environment_id: environment.id,
  resources: [
    {
      type: "github_repository",
      url: "https://github.com/owner/repo",
      mount_path: "/workspace/repo",
      authorization_token: process.env.GITHUB_TOKEN,
      checkout: { type: "branch", name: "main" },
    },
  ],
});
```

The `url` identifies the repository, `mount_path` sets where it is mounted, and `checkout` selects what to check out, here the `main` branch. The `authorization_token` is read from the `GITHUB_TOKEN` environment variable through `process.env`, so the value stays out of your code.